Claude in Microsoft Foundry is the way to access Claude models through Microsoft Foundry. It counts among Claude's developer tools, together with Claude in Xcode. It is separate from the Microsoft 365 connector, a pre-built integration that connects Outlook, OneDrive, Teams and other M365 services to Claude, and separate from Claude in Excel and Claude in PowerPoint.